**`use_azure_ad: true` on a `foundry` upstream**

`use_azure_ad: true` is the preferred authentication setting for a Claude apps gateway's `foundry` upstream, the `gateway.yaml` entry for Microsoft Foundry. It resolves through `DefaultAzureCredential`, which can use Managed Identity on AKS, ACI or App Service, the Azure CLI, or environment credentials. API keys set in `auth.api_key` also work, but they are project-wide and don't rotate automatically.

```yaml
upstreams:
  - provider: foundry
    resource: example-foundry
    auth: { use_azure_ad: true }
    # OR an API key:
    # auth:
    #   api_key: ${FOUNDRY_API_KEY}
```